A principal on Claude Platform on AWS whose only policy denies batch creation and file upload cannot run synchronous inference either, because nothing has granted it `aws-external-anthropic:CreateInference`. That happens when the Zero Data Retention (ZDR) feature lockdown, which denies `CreateBatchInference` and `CreateFile` on a workspace, is attached alone. Deny statements remove access and never supply it. The fix is a second IAM policy that allows inference: either a custom policy for synchronous inference on that single workspace, or the managed policy `AnthropicInferenceAccess`.